**How far can the Access Transparency side effect spread when we attach a key?**

*A teammate mentioned that bringing our own encryption key to Claude might enable it. I assumed it could only ever touch a single workspace.*

It can be wider than that. Attaching a customer-managed encryption key (CMEK), a key in your own cloud that Anthropic uses to encrypt certain data at rest, can turn on Access Transparency at either of two scopes: one workspace, or your whole organization. It's a possible effect, so find out which case applies to your setup before you attach, and tell other teams if the organization-wide scope is in play. The timing matters because the key can't be removed or replaced after it's attached.